**What Resumable Messages does for interrupted reasoning**

Resumable Messages lets Claude pick up the same line of reasoning in another Claude API request. It applies when thinking has consumed the whole of `max_tokens`, the limit that thinking and answer text share. In that case the limit is reached during the thinking itself, and the further request continues that same reasoning.